Pasting routines into a Slack channel that cannot reach the team's repo fails silently, so Anthropic's oncall-kit checks access first. Someone in the channel sends `@Claude what can you access from this channel?` and has Claude read back the policy file `ONCALL.md`. A failed read halts setup. A successful one removes the gap "channel connectivity: unverified" from `STACK.md`, the generated file that maps capabilities to connected tools. The check is part of Phase 4, Install, in the `oncall-setup` skill.